A student on a capstone project is making a Windows study-group app with live video. She has reached the point where the video library must be set up before anyone can join, and she wants to know which settings to fill in.

For the Zoom Video SDK, the settings go in a `ZoomVideoSDKInitParams` structure passed to `sdk->initialize(initParams)`. The Windows guide "SDK Architecture Pattern", from the partner-built Zoom plugin in anthropics/knowledge-work-plugins, sets two fields: `domain` is `L"https://zoom.us"`, and `videoRawDataMemoryMode` is `ZoomVideoSDKRawDataMemoryModeHeap`.

```cpp
ZoomVideoSDKInitParams initParams;
initParams.domain = L"https://zoom.us";
initParams.videoRawDataMemoryMode = ZoomVideoSDKRawDataMemoryModeHeap;
sdk->initialize(initParams);
```

The `sdk` object is the root singleton returned by `CreateZoomVideoSDKObj()`. In the guide's sequence, this initialization comes after the event delegate is registered with `addListener` and before the app calls `joinSession`.